**`authorization_response_iss_parameter_supported` and a missing `iss`**

`authorization_response_iss_parameter_supported` is the authorization server metadata field that decides what a Model Context Protocol (MCP) client does with an authorization response lacking the issuer parameter `iss`. Version 2026-07-28 of the MCP authorization specification gives two outcomes:

| Field value | `iss` in response | Client action |
| - | - | - |
| `true` | absent | Reject the response |
| `false` or absent | absent | Proceed |

A server that advertised `iss` and then omitted it has its response refused.